Service accounts give programs an identity of their own in a Claude Console organization, the kind of organization for building with the Claude API. Where a member is a person, a service account stands for a program. Code acts as a service account in two cases: when it uses Workload Identity Federation, and when it uses a service account key.